**Is it true that hand-picking risky items can sometimes be the main sampling method and not only an add-on?**

Yes. The audit-support skill in Anthropic's finance plugin calls this targeted, or judgmental, selection and gives it two roles. It supplements random selection for risk-based testing, and it serves as the primary method when the population is small or highly varied. The skill credits it with focusing on the highest-risk items and using testing effort efficiently. It also states the limits: a targeted sample is not statistically representative, and it may over-represent certain risks.